**`disallowedTools` option**

`disallowedTools` (`string[]`, default `[]`) lists tools to deny in a TypeScript Agent SDK `query()` call, and it accepts two forms. A bare name such as `"Bash"` removes the tool from Claude's context. A scoped rule such as `"Bash(rm *)"` keeps the tool available and denies the calls that match, in every permission mode including `bypassPermissions`. The match applies to the command as written.

```typescript
import { query } from "@anthropic-ai/claude-agent-sdk";

for await (const message of query({
  prompt: "Hello",
  options: { disallowedTools: ["Bash(rm *)"] },
})) {
  console.log(message);
}
```